# Which line of code is editing my history?

Knowing that a thinking block from `claude-haiku-5-5` was rejected is different from knowing where your program altered the content before it. Begin with the text of the Claude API's 400 "The block is bound to a different conversation," because it can state what changed. A manual search is another option. To have Claude Code locate the place, run `claude update`, open Claude Code in the repository that holds the integration, and enter `/claude-api preserved-thinking-migration`. The change you find is what fails the prefix check of preserved thinking.